**Q: What about a From header? Mail APIs have a "From" field in the body, and I'm curious how Claude Code's privacy mod tells the two apart.**

The mod counts a `From` header as a word that declares who is calling, which, together with the account's email address, gets a call refused. It recognises the header in two forms. `FROM_FLAG` is the command-line form:

```
-H "From: ..."
```

`FROM_KEY` is a quoted `"From"` key, and it counts only after the word `headers`. That condition separates the two cases you describe: a mail API's body passes, while a quoted `"From"` key following `headers` is treated as a request header.